Someone opening the changelog in the Zoom Video SDK for Android package to read detailed notes will be directed to external support portal pages, since the detail is not kept in the package. This observation is recorded in the Android versioning reference of the Zoom plugin for Claude, which is based on `zoom-video-sdk-android-2.5.0.zip`.